**Q: We're planning a launch announcement for our plugin, and I'd hate for it to appear in the Claude directory before we're ready. I believe we choose when it goes live after approval, correct? And can we see how the review is going?**

Correct on the timing: once a plugin is approved in the Claude directory submission portal, the developer decides when to publish it. Approval and publication are separate steps, so you can hold an approved plugin until your announcement is ready. As for progress, Anthropic's portal shows the plugin's review status, and it also shows recommended changes. Developers on paid Claude plans can submit plugins through this portal.